Tomasz maintains internal code in Anthropic's Python SDK and has a habit of marking every helper as private. He wrote one in a file that is already internal, called it from a neighbouring module, and now the type checker reports the function as unused.

According to the CLAUDE.md guide in anthropics/anthropic-sdk-python, underscore prefixes are for public modules only. In a file whose own name starts with `_`, no function, class or constant gets an underscore prefix, because the file name already marks the contents private. A second underscore adds nothing, and it makes pyright's `reportUnusedFunction` check fire on helpers that are used from other modules. Tomasz's fix is to drop the leading underscore from the helper's name.

TypeVars are treated differently: the guide says they always keep the `_T` spelling, including in these underscore-named files.